**Huge prompts from one workspace: can I limit tokens going in?**

*Our document-analysis workspace sends few Claude API calls, but each prompt is enormous. A cap on call counts wouldn't help. Is there something token-based, and where do I click?*

Yes. A workspace rate limit comes in three measures: requests per minute, input tokens per minute, and output tokens per minute. Input tokens per minute is the one that fits large prompts.

In the Claude Console:

1. Go to Rate limits at `platform.claude.com/spending/rate-limits`.
2. Choose the document-analysis workspace in the **Workspace** dropdown.
3. Find the model that workspace calls and click **Edit** next to it.

The **Edit** control sits beside each model, so make the change on the model your workload actually uses. Whatever number you enter can keep the workspace below the organization's limits but can't exceed them in practice.